**Is a per-workspace allowlist on the KMS key mandatory?**

*Someone told me Anthropic's AWS KMS setup locks the key to a single Claude workspace unless you open it up. Is that right?*

It's the other way around. The key policy you create during Anthropic's customer-managed encryption key (CMEK) setup lets every workspace in your Anthropic organization use the AWS KMS key. Narrowing that access is optional. If you want it, you add a condition to the key policy that names the permitted workspaces by their compartment IDs. Once that condition is in place, any workspace missing from the list can't use the key. If organization-wide access suits you, the policy from setup already provides it.